A developer on a sailing club's booking bot reads the first item of Claude's reply, expecting the weather lookup, and finds an entry with a blank string and a jumble of characters. She suspects a bug.

That entry is a thinking block. A Claude Messages API response that calls a tool can contain one ahead of the `tool_use` block, with empty `thinking` text and a `signature`. An example response from `claude-opus-5-6` has this `content`:

```json
[
  { "type": "thinking", "thinking": "", "signature": "EosnCkYICxIMMb3L" },
  {
    "type": "tool_use",
    "id": "toolu_01T1x1fJ34qAmk2tNTrN7Up6",
    "name": "get_weather",
    "input": { "city": "San Francisco" }
  }
]
```

Claude thought, called the tool, and stopped. Because the call is the second item here, the booking bot should locate it by its `type` rather than by position. It should also keep the thinking block, which is required in the next request during tool use even with empty text.